In a Go freight-quote assistant that reaches Claude through a cloud platform's client, a small home-made middleware counts outgoing requests. The count matches first attempts but never includes the retries on backup models after a declined request.

Registration order explains it. Retries made by the client-side refusal fallback middleware (beta), `betafallback.BetaRefusalFallbackMiddleware()` in Go, travel only through middleware registered after it. The counter was registered earlier, so it sees the original call and none of the retries. Moving the counter to a position after the fallback middleware makes the retries pass through it.

The place of registration matters too. A cloud platform's client rewrites requests, and the fallback middleware should receive the request before that rewrite. Registering it on the client gives it the request at that earlier point.